A freelance developer is setting up her first Zoom app and has to decide which permissions it should ask for. The strings she sees, full of colons, look arbitrary to her.

They follow a pattern, laid out in `granular-scopes.md`, a reference file in the OAuth skill of the Zoom plugin. That plugin is a partner-built Claude plugin in Anthropic's knowledge-work-plugins GitHub repository. The file maps each Zoom API endpoint to its granular OAuth scopes, the permission strings an app uses to call it.

A scope reads product:action:resource, optionally followed by `:admin` or `:master`. The voicemail read scope of Zoom Phone shows all three forms:

```
phone:read:voicemail
phone:read:voicemail:admin
phone:read:voicemail:master
```

Here `phone` is the product, `read` is the action and `voicemail` is the resource. She finds the endpoints her app calls in the tables and takes a scope listed beside each.